An engineer at an e-discovery vendor runs a nightly regression suite against Claude and logs the model string beside every result. Months from now she wants to compare runs, and she isn't sure whether a given string names one fixed version of a model or is a shorthand for something else. Her stopgap is a comment in the config file that reads "probably fixed?"

Claude Platform documents this under "Model IDs and versioning," at https://platform.claude.com/docs/en/about-claude/models/model-ids-and-versions. The page describes how three things work: model IDs, aliases, and pinned snapshots. Those are the concepts she needs before deciding what to record.

A model ID can also differ by platform. Claude Opus 5.6 is `claude-opus-5-6` on the Claude API and `global.anthropic.claude-opus-5-6` on Amazon Bedrock (bedrock-runtime), so her logs should note the platform along with the string.